Chen wrote a small script that runs whenever a Claude Code session starts and logs how it began. He wanted to count the sessions that were copied from another conversation, but they looked the same as reopened ones, so he tagged them by hand.

A SessionStart hook, which is the hook Claude Code runs when a session begins, reports a source value describing how the session started. Claude Code 2.1.214, released on July 18, 2026, changed SessionStart hooks to report source `"fork"` when a session begins as a fork. Before that release, forks were reported as `"resume"`. On 2.1.214 or later Chen can check for `"fork"` and stop tagging by hand. Any branch of his script that relied on `"resume"` to catch forks has to check for `"fork"` as well.